**Q: openshell-policy: why does a stop delete some sandboxes rather than stop them?**

Deletion applies to sandboxes in the Error state. In the openshell-policy reference from anthropics/claude-quickstarts, `agentpolicy stop` normally calls `StopSandbox` on each running NVIDIA OpenShell sandbox it covers, ending the Claude Managed Agents worker and its tools. That call cannot be relied on for an errored sandbox. The agent runs as the same user as the sandbox's main process, so it can kill that process, which puts the sandbox in Error. OpenShell 0.1.2 then answers `StopSandbox` with success yet leaves whatever the agent started still running. For that reason `agentpolicy stop` deletes a sandbox in Error instead of stopping it.